# Why the eight verification steps for the transparency log run in order

In Anthropic's Access Transparency transparency log (beta, read through the Compliance API), each verification step supplies something the next depends on. The chain starts on the customer's infrastructure with two locally held anchors: the origin `axt.anthropic.com/<organization UUID>` and the checkpoint saved last time. A checkpoint is a signed statement committing to every log entry through a Merkle root hash. Whatever the API returns stays untrusted until it verifies against those anchors.

1. **Key set.** Fetch and filter the verifier keys used for signature checks.
2. **Latest checkpoint.** Only the first run uses the checkpoint endpoint. Later runs request a consistency proof from the saved tree size, which returns the newest checkpoint with the proof.
3. **Origin.** The checkpoint's first line is compared byte for byte with the derived origin. A mismatch means rejection before any further work.
4. **Signatures.** The filtered keys are applied to the checkpoint.
5. **Append-only.** The new checkpoint is tied to the saved one.
6. **Inclusion.** For each new event on the Activity Feed, the verifier rebuilds and hashes every leaf entry the leaf-version rules call for, fetches the inclusion proof, and follows the audit path from each hash at the event's index to the root. One reproduction of the root verifies the event; with none, the served event differs from what the log committed.
7. **Re-check.** Events verified earlier are compared with their records.
8. **Save.** The verified checkpoint and a record of each verified event are stored as evidence and as the next run's starting point.

Inclusion comes sixth because its target, the root hash, is itself an API value until steps 3 to 5 have checked it.